**What arrives at my server when a member uploads a file?**

*I'm writing the handler for Claude Enterprise file checks. What's in the request?*

The request is called a file frame. File checks (beta, part of Inference hooks) send one to your AI security server for a covered claude.ai upload. It describes three things:

* **The file:** its metadata and sensitivity labels, plus its content only if **Send file content** is on.
* **The member:** ID, email address and group names, each included when available.
* **The context:** the app the member used, and the conversation ID if the app sends one.

Write your handler so that it tolerates a missing member ID, email, group list or conversation ID, since none of those is guaranteed.